**Who checks a subagent's report before it arrives in auto mode**

With the main Claude Code conversation in auto mode, a finished subagent's final report is not handed over straight away. The subagent's work and the report are reviewed first, provided Claude started the subagent through the Agent tool and it is not a teammate in an agent team. While the subagent is still running, its tool calls are evaluated using the same block and allow rules that the main conversation has. Both checks are done by auto mode's background classifier.